**Q: I figured CLAUDE.md was a one-time setup step. We write it when we adopt Claude Code and then leave it alone, right?**

That is not what Anthropic advises. Its article "How to scale agentic coding across your engineering organization" says to treat CLAUDE.md files like documentation. These files record repository conventions, environment setup and project-specific behaviors for Claude Code, and the article names two occasions for updating them: when architectural decisions change and when new patterns emerge. It also says how the edits should arrive: include them in pull requests alongside the code changes. A pull request that alters the architecture would therefore carry the matching CLAUDE.md update as well.